Monthly is the recommended starting cadence for spend reviews in Claude Enterprise. Once the defaults are set, spend moves slowly. A monthly pass over the analytics dashboard, which shows spend by model, top consumers and where usage is climbing, is therefore enough to catch a trend while the admin still has levers to pull. Reviews should run more often while the spending picture is still forming.